### `Session not found: <id>`

`Session not found: <id>` is a Claude Code error returned when you run `claude` with `--cloud <session-id>` and the ID or URL you supplied doesn't correspond to any cloud session you can access. It can appear with or without the `-p` flag. Compare the value you typed with the session's URL on claude.ai/code, the browser surface also called Claude Code on the web.